DocuSeal is a plugin listed in the Claude marketplace under the tagline "Sign, send & manage documents with DocuSeal". Its listing describes three main jobs that a user can carry out through Claude: creating document templates, sending them out for signing, and tracking the status of submissions. The listing page on claude.com carries an "Add to Claude" link for the plugin.